**Q: We run two AWS accounts. Since Claude Desktop verifies that a saved session ran on Bedrock before resuming it, I assume it also keeps the session in its original account?**

That assumption is wrong. For `/resume` on a Linux or macOS SSH host (Claude Desktop 6.28899.6 or later), the Amazon Bedrock check leaves out Claude Code sessions that hold another provider's reply or were ever opened under a Claude sign-in. It can't tell one AWS account or region from another. A session from an account with its own retention rules can therefore continue in another account. The check can also be trusted only as far as the session file that it reads.